**Q: Two things I need as an account executive: who makes the purchasing decision at my target accounts, and more companies like the ones I've closed. Does Lusha in Claude handle either?**

It handles both. For account research, the Lusha plugin for Claude maps decision makers and the buying committee, meaning the group of people involved in a purchase, at your target accounts. For the second need it offers lookalike prospecting, which finds companies and contacts similar to customers you have already won. The plugin's tool list includes `decision_makers_search`, `lookalike_companies` and `lookalike_contacts`. Lookalikes come at both levels, so you can search for similar companies or for similar people.